A 400 error with the following text means that a Messages API request tried to give Claude Sonnet 5.6 a fixed number of tokens for thinking:

```text
"thinking.type.enabled" is not supported for this model. Use "thinking.type.adaptive" and "output_config.effort" to control thinking behavior.
```

Sonnet 5.6 accepts only adaptive thinking, and effort is the only request parameter that controls how much it thinks. The setting to remove is the thinking budget, written as `thinking: {"type": "enabled", "budget_tokens": N}`.